**Q: I turned on file checkpointing in the Agent SDK but my checkpoint ID variable never gets filled. I thought enabling it was enough?**

Enabling checkpointing tracks the file changes, but receiving the checkpoint IDs is a separate setting. In the Claude Agent SDK, a checkpoint ID is the UUID of the user message for a prompt that starts a turn, and the `replay-user-messages` extra argument is required to get those UUIDs in the response stream.

Python:

```python
options = ClaudeAgentOptions(
    enable_file_checkpointing=True,
    extra_args={"replay-user-messages": None},
)
```

TypeScript:

```typescript
const opts = {
  enableFileCheckpointing: true,
  extraArgs: { "replay-user-messages": null }
};
```

The value is `None` in Python and `null` in TypeScript. With it set, each replayed prompt carries the `message.uuid` that you pass to the rewind method.